A print shop's quoting assistant got a reworded prompt last week, and some staff think the quotes became vaguer. The developer would like to compare old against new on real orders and go back if the old one wins. Her code, however, registers a fresh configuration for every quote, so there is no history to compare.

Claude Managed Agents, in beta, provides that history when the agent is created once and then updated. The agent is a persisted config, and each update that changes it creates a new immutable version. Sessions, the individual runs, can pin a version through their `agent` field:

```
agent: {type: "agent", id, version}
```

For an A/B test she sends some orders to sessions pinned to one version and the rest to the other. To roll back after a regression, she pins new sessions to the earlier version. Calling `agents.create()` on each run forfeits both abilities.